Dana is building a dashboard that shows deployments launched through a Model Context Protocol (MCP) server, and she needs to know which labels a running job can carry. With MCP Tasks, an extension where a server returns a durable handle for long-running work, every task has one of five statuses:

- `working`: the operation is in progress.
- `input_required`: the server needs client input before it continues, and the requests appear in `inputRequests`.
- `completed`: the operation finished, and the `result` field holds the final output.
- `failed`: a JSON-RPC error occurred during execution, with details in the `error` field.
- `cancelled`: the operation was cancelled, although a cancellation request is not always honored.

Dana can map each status to one badge. The extension works only when both client and server opt in, and host support varies by client.